Clearing a launch, publishing a marketing claim and approving a claim for external use all carry legal consequences, so Anthropic's product-legal plugin stops before them when its user is not a lawyer. During the stop it asks whether an attorney has reviewed the step and prepares a short brief meant to keep the attorney conversation quick. Non-lawyer users are told about this behavior during setup, in the `cold-start-interview` skill of the anthropics/claude-for-legal GitHub repository.